For one staff member to read another's conversation with Claude, the person who had that conversation has to share it. Without that step, coworkers don't see it. This is the default chat privacy on the Claude Team and Enterprise plans. A separate route to the content exists on both plans: the organization-wide data export, which the organization's single Primary Owner can run.